A missing IAM action is one of two causes to check for a 403 from Claude Platform on AWS, the Anthropic-operated service that uses AWS IAM for access control. The principal, meaning the AWS identity making the call, may lack an action that the request requires. The other candidate is a wrong `workspace_id`. Either way, the status code shows that the request reached the server, which sets it apart from a missing region or workspace ID, where the client throws at construction.